**Seeing edits pile up during a refactor**

A mobile developer has asked Claude Code to rename a module across an app. To follow along, he keeps a second terminal window open and reruns a comparison of the files every minute or so. Claude Code's fullscreen rendering makes the extra window unnecessary.

Fullscreen rendering is a research preview that draws the interface on the terminal's alternate screen; `/tui fullscreen` turns it on inside a conversation. In that mode he runs:

```text
/diff
```

The command opens the diff panel beside the conversation. He reads Claude's messages and watches the changes accumulate in the panel while Claude is still working. If he is unsure which renderer is active, `/tui` with no argument prints it.